**A helper that seems to have fewer abilities on the side**

Anselm wrote a custom helper for his data pipeline in Claude Code. It could use a certain built-in tool when the conversation paused for it, yet the tool seems missing when the helper runs alongside his own work.

The difference comes from how Claude Code runs subagents, the assistants that handle delegated tasks in their own context window. Background subagents, which run concurrently with the main conversation, get a smaller built-in tool set than foreground subagents, which block the conversation until complete. Two exceptions are not reduced this way: conversation forks and resumed foreground subagents.

To have Claude wait for the helper in an interactive terminal session, Anselm sets `CLAUDE_CODE_FORK_SUBAGENT` to `0` to turn fork mode off, runs `claude` again, and asks Claude to wait for the report.